The reliable knowledge cutoff is the date through which a Claude model's knowledge is most extensive and reliable. Claude Fable 5 has January 2026, which is also its training data cutoff. Four current models have later dates: June 2026 for Claude Fable 5.2 and Claude Haiku 5.5, and October 2026 for Claude Opus 5.6 and Claude Sonnet 5.6. Among these five, Claude Fable 5 has the earliest cutoff.